**A digest writer with no reason to browse**

Elevator technicians file long maintenance logs, and a facilities company wants short digests drawn from those logs alone. Web lookups add nothing to the job, so the developer wants the smallest agent definition with them switched off.

On Claude Managed Agents, one Markdown file synced by the Anthropic CLI's `ant apply` (`ant` 2.18.0 or later) is enough. The YAML frontmatter is the agent config. It includes the `agent_toolset_20260401` toolset and disables `web_fetch` and `web_search` in `configs`. Whatever follows the closing `---` is the system prompt.

```markdown
---
# agents/summarizer.md
name: Summarizer
model: claude-sonnet-5-6
tools:
  - type: agent_toolset_20260401
    default_config: {permission_policy: {type: auto}}
    configs:
      - {name: web_fetch, enabled: false}
      - {name: web_search, enabled: false}
---

You are a helpful assistant that writes concise summaries.
```

Running `ant apply agents/summarizer.md` prints the plan and, at a terminal, asks for confirmation.